**`field()` and `extra_fields()` removed from Rust SDK types**

`field()` and `extra_fields()` were removed from the types of the Anthropic SDK for Rust in version 0.3.0, released on 2026-12-18. A field that the SDK doesn't know is now read by converting the value to JSON, or by calling `unvalidated()` on the call:

```rust
serde_json::to_value(&value)?["name"]
```

Your program then needs the `serde_json` crate. The SDK still keeps unknown fields and sends them back with the value.